`remote-api-integration` is the skill in the Remote.com plugin for Claude that deals with building integrations against the Remote.com REST API (developer.remote.com). That API is described as serving global HR, payroll and EOR. The skill applies when a developer is finding the right endpoint or scope, reading an endpoint's contract, or calling REST endpoints.